Field technicians photograph equipment nameplates, and a maintenance app is meant to read those photos alongside a long service manual and write up repair steps. The developer had planned a separate text-extraction step for the pictures and is unsure how much manual fits in one call to Claude Haiku 4.5.

Claude Haiku 4.5 takes both text and images as input, so the photos can go in with the manual. What comes back is text only, which suits written steps but rules out asking for a generated picture. The context window is 200K tokens, or roughly 150k words. The reply has its own ceiling: max output for Claude Haiku 4.5 is 64K tokens, the limit on the synchronous Messages API. The developer should size the manual excerpt against the 200K window and keep the write-up within 64K.